**Q: I came across something called "Windsor.ai for Web Analytics" while browsing Claude add-ons. What is it?**

Windsor.ai for Web Analytics is a plugin listed in the Claude marketplace at claude.com/marketplace/plugins/windsor-ai-for-web-analytics. Its purpose, as the listing puts it, is to let you "Ask about your website and organic search traffic from Claude through Windsor.ai." You put a question to Claude, and the data behind the answer comes by way of Windsor.ai. The listing shows an "Add to Claude" button, and the plugin bundles a connector named Windsor Web Analytics, seven skills, four slash commands such as /traffic-report, and an analyst called web-analytics-analyst.